A reviewer asks the developer of an invoice-extraction service why her Claude cost plan skips some model and effort combinations. She needs to state what makes skipping reasonable.

Her plan is a staircase walk, a monotone path through a grid of model tiers (rows) and effort notches (columns). It rests on two regularities. First, within one tier, cost rises with effort. This was measured in every row of two programs, although cost bands across tiers can overlap. Second, at fixed effort, quality rises with tier, which held in every measured pair.

The second regularity can bend. Where it does, the walk mis-prunes, discarding cells it should have kept. Catching that is part of the purpose of the registered confirm run. Her plan for the invoice service should state these regularities and include that confirm.